# Runbook: swapping an over-privileged API key in a Claude Managed Agents vault

**When to use this.** A vault, the credential store of Claude Managed Agents, holds an `environment_variable` credential whose key grants more than the agent's job requires. An agent that only reads from Notion but holds a key that can also modify content is an example. The agent can do anything its key allows, so each surplus permission widens the blast radius if the agent behaves unexpectedly.

**Step 1: issue a narrower key.** At the third-party service, create a key limited to what the task needs.

**Step 2: update the existing credential.** Secret values can be changed in place, so archiving is unnecessary. Put the new key in `secret_value` and leave `secret_name` (for example `NOTION_API_KEY`) as it is. The `display_name` is also editable, as is `injection_location` on environment-variable credentials, if either needs correcting at the same time.

**Step 3: skip the read-back check.** Vault secrets are write-only. Reading the vault returns metadata and never the secret, so you cannot compare the stored value with the key you issued.

**Step 4: test in a session.** The vault stores credentials of every type as provided and does not validate them until session runtime. An accepted write therefore says nothing about whether the new key is valid. Start a session with the vault attached and give the agent a task that calls the service.

**Step 5: read the emitted errors.** An invalid credential appears as an authentication or downstream error during the session. The error is emitted, yet the session carries on, so a session that reaches its end is no evidence that the key worked.